**Q: How does Claude for Manufacturing keep its setup from feeling like a long questionnaire?**

The plugin's onboarding skill has a rule called "Hand-hold, don't interrogate," and it gives Claude three instructions. Claude says what each step is for before asking anything in it. Claude reads what the plant can hand over before asking about what it can't. And any question that a document has already answered becomes *confirm or correct*, with the file named. In practice, when a dropped file already contains the answer, the person is shown that value and the file it came from and is asked to confirm or correct it.